**Worked example: from 32 candidates to one chat agent setting**

This walk-through follows the Python notebook in the Claude Cookbook's Claude API latency guide, published November 2, 2026.

**Step 1. Fix the bounds before reading results.** A frozen dataclass records the accuracy needed and the wait to rank on.

```python
@dataclass(frozen=True)
class Bounds:
    bar: float   # the share of tasks it needs right
    metric: str  # "p50", "p90", "first token p50", or "first token p90"

chat = Bounds(bar=0.95, metric="p50")
```

Here "p50" is the median seconds per task.

**Step 2. Drop settings under the bar.** Eight model settings were crossed with prefetch (saving the agent's first lookup) and bigger pages (a lookup tool option), each on or off. All 32 ran 154 tasks for three rounds, and 25 reached 95%.

**Step 3. Sort by the metric and take the first.** The eight fastest survivors all used Opus 5.5 with fast mode, which speeds up output. First place went to low effort with prefetch and bigger pages: 2.3 seconds p50 time to last token, 96.9% correct, about $0.056 per task.

**Step 4. Mark ties.** A setting whose difference from the leader is "not significant" counts as tied. Two Opus 5.5 fast mode settings qualified at 2.4s, namely low effort with prefetch (97.7%) and medium effort with prefetch and bigger pages (97.9%).

**Step 5. Do not reuse the pick for another metric.** No setting was fastest on every measure. Prefetch delayed the first token in every model setting, moving the 90th percentile from 0.65s to 0.92s on Opus 5.5 low with fast mode, 0.71s to 1.69s on Sonnet 5.5 high, and 0.82s to 3.39s on Haiku 5.5 high. It fits products measured on task time rather than time to first token.

Service conditions affect latency, so these numbers may not replicate.